**Q: Everyone mentions an "Import your Skilljar progress" banner in Claude Academy. I finished a lesson on anthropic.skilljar.com yesterday and see nothing. Broken?**

Probably not. Claude Academy shows the banner only when there is course activity under your Claude account's email address, and activity on the old site can take up to two days to show up. Check first that your Claude account email matches your Skilljar email, then give it the two days.

If the emails match and the option is still missing from both Your learning and Settings after that, contact support through the support messenger in the corner of the page. Note also that the banner doesn't return once you've already imported.